**Pre-launch checklist for a Claude research agent that thinks and calls many tools**

Work through these items before releasing an agent built on the Claude API. The context window is all the text Claude can reference for one response, including the response itself: 1M or 200k tokens, depending on the model.

- [ ] **Measure the tool definitions.** They are part of every request and count toward the window. If the catalog is large, consider the tool search tool, which defers tool definitions and so reduces the space they consume. The token counting API estimates a request before you send it.

- [ ] **Handle a response with no text.** Thinking, Claude's reasoning output, draws on the same window as the answer. When a conversation is nearly full, the limit can fall in the middle of the thinking block, and the truncated turn then holds no text response at all. On Claude Haiku 4.5 the limit is 200k tokens. Make sure the interface does not assume that text is always present.

- [ ] **Confirm whether thinking is interleaved.** Interleaved thinking lets Claude reason between tool calls. A request that uses adaptive thinking gets it automatically. A request that uses manual extended thinking gets it only where the model supports it, so verify your model.

- [ ] **Decide whether the model needs a stated budget.** Task budgets give a model an explicit budget. Check that your model supports them and that your team is comfortable shipping on a beta feature.

- [ ] **Plan for long sessions.** Server-side compaction summarizes earlier conversation so that work can continue past the limit. It is in beta for Claude 4.6 and later models and Claude Mythos Preview.